**Marking up, filling and signing a PDF with Claude**

Someone who needs to mark up a contract, complete a form while seeing the result, add an approval stamp or put a signature on a page, and then keep the annotated file, can do all of it in one live interactive viewer. Anthropic provides that viewer through a plugin in its anthropics/knowledge-work-plugins GitHub repository. The tool for viewing, annotating and signing PDFs this way is called the PDF Viewer plugin.